**Which connectors Claude Tag uses in channels and DMs**

Claude Tag picks its connectors based on where in Slack you message Claude. A channel session uses the connections an admin attached to the channel. Claude can also use your personal connectors in a channel, for your own tasks and only after you allow it. A one-to-one DM works differently: it runs on your own claude.ai account and uses that account's connectors.